`@anthropic-ai/foundry-sdk`, `Anthropic.Foundry` and `github.com/anthropics/anthropic-sdk-go/v2/foundry` are the Foundry-specific packages for TypeScript, C# and Go respectively. Anthropic's client SDKs support Claude in Microsoft Foundry through either a platform-specific package or a client class, and these three languages each install a package of their own for it.

```bash
# TypeScript
npm install @anthropic-ai/foundry-sdk

# C#
dotnet add package Anthropic.Foundry

# Go
go get github.com/anthropics/anthropic-sdk-go/v2/foundry
```